The test run has finished on a database consultant's machine, and his client is waiting on a call to hear how it went. He ran the Promptfoo evaluation in the Text-to-SQL cookbook from Anthropic's claude-cookbooks repository, using `npx promptfoo@latest eval -c promptfooconfig.yaml --output ../data/results.csv`, and now he needs a way to look at what came out.

The cookbook's evaluation README gives a follow-up command for this step. After the evaluation has run, the results can be viewed with:

```
npx promptfoo@latest view
```

Like the evaluation command, it uses npx, which runs promptfoo directly. If he finds some failing tests in the results, that is in line with the README, which says the evaluation was designed to be moderately challenging.